A sewing pattern app resizes measurements for different body sizes. Worried about arithmetic slips, its developer appended "re-verify before responding" to every request sent to Claude Opus 5. Cost per request went up, while the answers stayed as good as they were before.

That outcome matches how Claude Opus 5 behaves. The model catches and fixes its own mistakes well without any prompting. An instruction to look again asks for a re-check it already performs, so the instruction compounds with the built-in behavior. The result is added cost and no better output.

For Claude Opus 5, the developer should remove the line, along with similar ones such as "double-check your answer," and describe only the resizing task itself.